**Review checklist for a deck built with the competitive-analysis skill**

A finished competitive landscape deck can be checked against the standards that the competitive-analysis skill, in Anthropic's anthropics/financial-services repository, applies throughout.

**Fidelity to the request.** Whatever the user specified is a requirement and not a suggestion.
- Do slide titles and section names use the user's exact wording?
- Is each "embedded chart" a real chart object with data labels, and not a formatted table?
- Is every listed competitor and every listed year present?
- Do values and ratios match what the user stated?

**Message**
- Are slide titles insights? The skill's example is "Scale leaders pulling away from niche players" in place of "Competitive Analysis".
- Are signposts quantified, as in "Margin below 40%" in place of "margins decline"?
- Do ratings show the actual figure next to the dots?

**Typography, set explicitly**
- Slide titles: 28-32pt bold
- Section headers: 18-20pt bold
- Body text: 14-16pt, never below 14pt
- Table text: 14pt
- Sources and footnotes: 14pt, gray
- One size for each element type across the deck

**Charts**
- Is the legend inside the chart boundary and clear of the plot area?
- Do pies (up to 6 slices) have a right-side legend, and line or bar charts (up to 4 series) a bottom legend?
- Has data with more than 6 series been split into multiple charts or moved to a table?
- Do pie slices carry their percentages, and not just the legend?

**Tables and color**
- Is the header row bold and light gray, with numbers right-aligned and text left-aligned?
- Does the deck hold to at most 2-3 muted colors (navy, gray, one accent) with the same meanings throughout?